An insurance broker makes a team code mandatory for Claude chats, and its developer adds an alert that fires whenever spend appears without one. The alert fires every week, and nobody can find a member who skipped the field.

The alert rests on a wrong assumption. In the Usage and Cost Analytics API (beta, header `analytics-usage-cost-2026-08-24`), chat and session tags are reported through `tags.claude_apps`, and rows where that value is `null` are expected even when the tag is required.

Two sources of such rows fit here. One is any chat or session that had no value for the tag, a group that includes all incognito chats. The other is usage from apps in which members have no way to set tags. The broker's report should keep an untagged line as a regular category, since a nonzero amount doesn't prove that someone ignored the rule.